`aws-external-anthropic:UpdateComplianceSettings` is the IAM action needed to turn on the Compliance API on Claude Platform on AWS. Your IAM principal needs it on `Resource: "*"`, and the `AnthropicFullAccess` policy includes it. With that permission, use the **Compliance API** toggle on the Compliance page of the Claude Console, at platform.claude.com/data-controls/compliance. The Compliance API must be on before you can read Access Transparency events.